**A leftover variable that turns off the provider's review**

While experimenting last month, Connor, a data engineer at a sports analytics company, set a few variables on his workstation and forgot about them. Now he is testing the team's gateway there, and sessions never ask the provider to judge Claude's actions.

The Claude Desktop diagnostic report explains it. Among the `cli_api_auto_mode_server_check` lines in `cli-diagnostics-log.txt`, a `not_requested` line with reason `third_party_switch_off` or `user_switch_off` means the `CLAUDE_CODE_AUTO_MODE_SERVER` variable is turning off the provider's Auto mode review. Both reasons have the same fix: Connor removes that variable from the test device. Because a session writes each kind of line only once, he then starts a new Code session in **Auto** mode and repeats the test.